To shorten a long prompt, the maker of a text-adventure narrator on the Claude API wants to delete a paragraph telling the narrator never to decide actions on the player's behalf. In the eval transcripts, the paragraph seems only to make scenes hesitant, and no transcript shows it helping.

That evidence is lopsided. A transcript records what a prompt block makes the model do. It cannot display what the block prevents, or what it enables without visible action, so a working safeguard can look idle. In eval hill-climbing (repeated rounds of analyzing failures, applying a change and rerunning a fixed eval), any proposal to remove something should therefore make two predictions: which cases will recover and which will regress. For this game, the proposal would list the hesitant scenes as likely recoveries and name the cases where the narrator may start choosing for the player.